One successful answer from Claude about render-queue times convinced a film post-production developer that both of the studio's hosts were healthy. A single call doesn't establish that. When a Claude Enterprise MCP tunnel runs on several clusters or hosts, each one's `mcp-proxy` log (the log of the tunnel stack's proxy) has to be read.

Have a member ask Claude to use one of the connector's tools, then run this on every Docker Compose host within 2 minutes:

```bash
docker compose logs --since 2m mcp-proxy | grep "request completed"
```

If a host shows nothing new, repeat the tool call and look again, continuing until each host has a new line. A `status` of `200` or `202` on the line with the connector's hostname in `request_host` is the passing result. There is one exception: when the procedure being followed names the install to test, test that install.